The Claude Code README has a "Privacy safeguards" part in which Anthropic states that it has implemented several safeguards to protect the data of people using its agentic coding tool. The safeguards it names include limited retention periods for sensitive information, restricted access to user session data, and clear policies against using feedback for model training. For full details, the README refers readers to Anthropic's Commercial Terms of Service and Privacy Policy.